Klaviyo's plugin in the Claude marketplace lists five campaign tools:

```
get_campaigns
get_campaign
create_campaign
assign_template_to_campaign_message
get_campaign_report
```

Three of the names begin with `get_`, and they refer to campaigns in the plural, a campaign in the singular, and a campaign report. The other two name actions that go beyond retrieval: creating a campaign and assigning a template to a campaign message.